"Sampling responses from Claude beyond the max tokens limit" is a Claude Cookbook notebook published on May 8, 2024. It demonstrates how to get a response longer than the `max_tokens` limit of one Claude API request. The method is a prefill: the content of the previous, cut-off message is sent back as a final assistant message so that Claude continues it. The notebook runs on `claude-haiku-4-5` because Claude Haiku 4.5, a legacy model, is the only one that accepts assistant-message prefill. Current models (Claude Opus 5.5, Claude Sonnet 5.5, Claude Fable 5.1 and Claude Haiku 5.5) return a 400 error for such a request.